`<example 3>` is the car insurance sample within `EXAMPLES`, the dialogue string in Anthropic's Python Acme Insurance chatbot for the Claude API. A shopper asks what Acme offers. The assistant restates the content of `STATIC_CAR_INSURANCE`, the constant holding car coverage facts, as five bullets: liability, collision, comprehensive, medical payments and uninsured/underinsured motorist coverage. It then mentions the optional coverages (rental car reimbursement, roadside assistance, new car replacement) and asks whether the customer wants more details.